Noor has accumulated three experimental setups for her Claude Code cloud sessions and wants to retire two and adjust the third. She also sees an entry she never made and wonders whether her teammates can see her experiments in the same way.

All of this is handled in the environment selector at claude.ai/code, where cloud environments are added, edited, and archived. It is the first control in the row under the message box on the screen for starting a new session, and reaching that screen requires completing web onboarding. The environments Noor created are personal to her account. The unfamiliar entry is likely a shared environment, because those are created by an Owner and appear in the selector alongside a user's own.